**Bypass permissions mode and the iOS simulator**

Bypass permissions mode is the permission mode in which Claude might control an iOS simulator and take screenshots of it without asking first. This applies to the iOS Simulator pane in Claude Code Desktop, a public beta on macOS, where Claude otherwise asks for consent before it first controls a device. To have Claude ask before it uses a simulator that you haven't explicitly allowed, switch the session to a permission mode such as **Manual**.